**Q: I have a Python class holding `self.client`, `self.model`, `self.system` and `self.messages`. What steps belong in the method that sends one chat turn to Claude?**

Four steps, in order: record the user turn, call the Messages API with everything so far, record the reply, and return it. In the `ConversationManager` pattern for the Anthropic Python SDK, `send()` does this:

```python
def send(self, user_message: str, **kwargs) -> str:
    self.messages.append({"role": "user", "content": user_message})

    response = self.client.messages.create(
        model=self.model,
        max_tokens=kwargs.get("max_tokens", 16000),
        system=self.system,
        messages=self.messages,
        **kwargs
    )

    assistant_message = next(
        (b.text for b in response.content if b.type == "text"), ""
    )
    self.messages.append({"role": "assistant", "content": assistant_message})
    return assistant_message
```

`max_tokens` defaults to 16000. The call passes the complete `self.messages` list rather than only the newest message. The reply is saved under the `assistant` role, so it goes out with the next request, and the caller receives it as a string.